The backend of a community theater's rehearsal scheduler is written in Ruby and uses Claude Managed Agents. Its developer has just revised the agent's instructions and wants the code that opens a session to state which revision it refers to, not only which agent.

An update that changes an agent creates a new version, and `client.beta.sessions.create` accepts a typed hash for `agent` that carries the version number. The hash has three keys: `type` is the string `"agent"`, `id` comes from `agent.id`, and `version` comes from `agent.version`.

```ruby
session = client.beta.sessions.create(
  agent: {type: "agent", id: agent.id, version: agent.version},
  environment_id: environment.id,
  async_tools: {type: "enabled"},
  title: "Spring rehearsal plan"
)
```

In this snippet, `agent` is the object returned by `client.beta.agents.create`, and `environment` comes from `client.beta.environments.create`. The other accepted form is the bare ID, `agent: agent.id`.